A school district's IT administrator regenerates the fixed access token for the library catalog's MCP server each term. The homework-help agent still has last term's token saved, and she needs to put in the new one.

For this she calls Update a Credential in the Claude API (beta), `POST /v1/vaults/{vault_id}/credentials/{credential_id}`. A static bearer credential is a vault credential that stores a bearer token for an MCP server. Its update uses `auth.type` `"static_bearer"`, and the `token` field replaces the stored token:

```json
{"auth": {"type": "static_bearer", "token": "spring-term-token"}}
```

The token must be 1 to 8192 characters long and contain no control characters, so she strips any trailing line break left over from copying it out of a file. If the catalog moves to another address, this update won't follow it, because the credential's `mcp_server_url` is immutable.